**Multi-group spend limit (Claude Enterprise)**

Multi-group spend limit is a setting found under Spending defaults in Claude Enterprise. It matters when one member belongs to several groups that carry different spend limits, and it controls whether the higher or the lower of those limits applies. Group spend limits exist only for usage-based billing organizations. An individual limit on the member still overrides any group limit, and the org-wide limit stays the hard ceiling.